Pipeline and backlog, go-to-market strategy and the sales process, concentration and retention metrics, and a breakdown of customers by number, segment and geography all describe who buys from a company being sold. An analysis of top customers belongs with them, anonymized if the process has not yet reached a letter of intent (pre-LOI). The cim-builder skill in the Investment Banking plugin of anthropics/financial-services places these topics in the Customers & Sales chapter of a Confidential Information Memorandum.